**One helper for everything a Rust client sends to a session**

User messages, tool confirmations and custom tool results all reach a Claude Managed Agents session (beta) by the same route, so a small closure avoids repeating the request builder. It accepts any `BetaManagedAgentsEventParams`, sets the session ID on `EventSendParams` and calls `events.send`. The caller awaits what the closure returns. A user turn comes from the `user_message` constructor.

```rust
use anthropic::types::beta::sessions::events::{
    BetaManagedAgentsEventParams as UserEvent, EventSendParams,
};

let events = client.beta().sessions().events();
let send = |event: UserEvent| {
    events.send(EventSendParams::builder().session_id(&session.id).events([event]).build())
};
send(UserEvent::user_message("Summarize the build log")).await?;
```